Extending a prompt cache entry's life on the Claude Messages API does not require generating any text. A replay of the earlier request can ask for zero output tokens, in which case it returns no output, refreshes the cache lifetime, and costs only slightly more than the cache read. This is the pre-warming request, sent with `max_tokens` set to 0. When Anthropic tried it against an entry that already existed, the refresh worked on Claude Haiku 5.5, Claude Sonnet 5.5, Claude Opus 5.5 and Claude Fable 5.1.